**Q: I've inherited a pile of badly scanned pages, and some of them are handwritten notes. Is the LlamaParse plugin for Claude meant for that kind of material?**

According to its Claude marketplace listing, yes. Low-quality scans and handwriting both appear among the document features for which LlamaParse is described as especially helpful. The listing argues that this material needs "specialized document processing beyond what general-purpose models provide," and it presents LlamaParse as the service for that job.

Treat this as the listing's own claim about the product. To try it on your pages, you would connect Claude to LlamaParse through the plugin, which requires a LlamaParse account.